An application built on Claude Managed Agents (beta) may need to respond to `agent.tool_use` and `agent.custom_tool_use` events, recover when its connection drops, or dedup streamed events against `events.list`. Any of those needs points to the Anthropic SDK as the right tool. Poking at a session by hand or giving a demo is a lighter job, and for that a shell script with the `ant` CLI works: open the event stream, then send, then read, which is the stream-before-send loop.